The `configs` argument holds per-member settings for a beta browser toolset driver in Anthropic's Python SDK. Members are the individual browser operations, such as `navigate`, and each listed member can be enabled or disabled. Include just the ones you're changing. Here `MyBrowser` is your own driver class, it must implement `read_console`, and `backend` is the first argument its constructor takes:

```python
browser = MyBrowser(
    backend, configs={"read_console": {"enabled": True}, "navigate": {"enabled": False}}
)
```